Read-only credentials in a Claude Tag Bundle include those that Claude can't use for either of two reasons: the credential is waiting for approval, or it isn't enabled in claude.ai. In both states, the Claude Tag API (beta, Claude Enterprise organizations only) returns `read_only` as `true`. You can fetch the credential through the API, but updating or deleting it returns `400` with `credential_read_only`. Unsupported `auth.type` values and settings that the API lacks are the other causes of read-only status.